**Running Claude Managed Agents with `limited` networking. The agent reads pages from one vendor's site. Is putting that site in `allowed_domains` the whole job?**

Under `limited` networking there is a second place: a site known in advance goes in `allowed_domains` and in the environment's `allowed_hosts` too. The full procedure is:

1. List both `web_fetch` and `web_search` explicitly in the `configs` of `agent_toolset_20260401`.
2. Set `enabled: true` only on the ones that the job needs. Reading URLs calls for `web_fetch`.
3. Put the vendor's site in `allowed_domains`.
4. Add it to the environment's `allowed_hosts`, because networking is `limited`.

Steps 1 and 2 look like this for your agent:

```json
"configs": [
  { "name": "web_fetch", "enabled": true },
  { "name": "web_search", "enabled": false }
]
```